**Getting permission to call Claude from an AWS account**

Before sending Claude requests through Amazon Bedrock, a developer has to ask AWS for access to Anthropic's models. One thing to check along the way is the region: a Claude model available on Bedrock in one AWS region may not be available in another, and AWS's model-availability-by-region documentation has the current picture. The request itself is made in the AWS Console by opening Bedrock and then Model Access.